**Q: Suppose nobody responds when a Claude Managed Agents tool wants sign-off. Does the platform eventually deny it and move on? That's what I'd expect.**

It doesn't. A tool-use event whose `evaluated_permission` is `ask` marks a call that is paused, and the pause has no time limit. The call waits indefinitely until your client sends a `user.tool_confirmation` event.

Write the runtime code so that every such event gets its `user.tool_confirmation` when it arrives on the session's event stream, with no `ask` call skipped or set aside for later. There is a second cost to ignoring one: without async tools, the paused call also blocks new messages to the session.